Theo's monorepo has a different set of environment variables in each service folder, managed with direnv. When Claude Code moves from one folder to another with `cd`, he wants his environment handling to react to the move. So far he has been asking for it in his prompts each time.

The `CwdChanged` hook event is built for this kind of case. Hooks are user-defined handlers, such as shell commands, that Claude Code runs automatically at specific lifecycle points. `CwdChanged` fires when the working directory changes, for example when Claude executes a `cd` command. It is useful for reactive environment management with tools like direnv.

Theo registers a command hook on `CwdChanged`. Each time the directory changes, Claude Code passes JSON context about the event on stdin, and his script performs his environment step.